**Amazon Bedrock with SSH remote sessions**

Amazon Bedrock can be used with a named profile in SSH remote sessions in Claude Desktop on third-party (3P), and a session that is saved on the host can be resumed. An SSH remote session runs the Claude Code engine on another machine reached over SSH, and that host needs its own network route to the inference endpoint. The feature requires Claude Desktop 1.40609.0 or later and is off until hosts are allowed with `sshHostAllowlist`.